If a Slack thread with @Claude was already open when an admin added a link to an external service, that thread will not have the new integration, because each existing thread retains the configuration in place when it began. The fix is to start a fresh thread. The claude-tag-troubleshoot plugin's `config-guide` skill states the rule behind this: a connection installed under Claude in Slack in the claude.ai admin settings applies from the next new session.